At a tutoring company, the backend engineer watches every notification from Zoom bounce off his server. The check that proves a message really came from Zoom keeps failing with a 401 or "Invalid signature", and he doesn't know where to look first.

The webhooks troubleshooting guide in the Zoom plugin (partner-built, in Anthropic's knowledge-work-plugins repository) names three common causes of failed signature verification, and he can test each in turn.

The first is the body. If the HMAC, the keyed hash behind the signature, is computed over a re-serialized body, whitespace or key order can differ from what arrived. The second is the secret: the webhook secret and the OAuth secret are different values, and using the wrong one breaks the check. The third is the prefix, which must be included exactly in this form:

```
v0:{timestamp}:{body}
```